**A recorded marketplace URL that Claude Code won't fetch**

Claude Code records a source URL for a plugin marketplace added from one, and it declines to clone or fetch from some URLs. When a catalog's entry holds such an address, Claude Code stops loading the marketplace and its plugins and labels it `is added but ignored`. You can tell that the URL is the cause from the sentence that comes next, which reads either `Its git URL can't be used: <reason>` or `Its URL can't be read as an https:// or http:// address`.